Elena is planning a large migration and pictures several copies of Claude Code working in parallel, picking items from a common to-do list and messaging each other directly. She has spent an afternoon searching the Claude Agent SDK options for a setting that turns this on.

What she describes is agent teams, which coordinate multiple Claude Code instances with shared task lists and direct inter-agent messaging. One session acts as the team lead and coordinates work across independent teammates. Agent teams are a Claude Code CLI feature and are not directly configured via SDK options, which explains her empty search. If she only needs her SDK agent to delegate an isolated subtask to a fresh context, subagents are the SDK feature for that, set up with the `agents` parameter plus `allowedTools: ["Agent"]`.